**Remembering across turns that advice was requested**

Before reminding an executor model to consult its advisor model, an agent loop must know whether any turn so far already did. A check of the latest response alone would forget earlier calls, so the result is accumulated in a variable that outlives each iteration. With the Claude Python SDK and the beta advisor tool:

```python
advisor_called = False  # set once, before the loop

# after each response
if any(
    block.type == "server_tool_use" and block.name == "advisor"
    for block in response.content
):
    advisor_called = True
```

Both conditions matter: the block type is `server_tool_use` and its name is `advisor`.